A research-agent product runs long tasks for customers in several markets. The developer wants the agent's model calls served from the US as a rule, with an occasional run allowed anywhere. His workaround is maintaining two nearly identical agents.

Claude Managed Agents makes the duplicate unnecessary. Data residency there is set at the agent level: he puts `inference_geo` in the agent's model configuration, which pins the geography serving model requests for sessions running that agent. The value `"us"` means US-based infrastructure only, and `"global"` means any available geography. When a particular session needs something different, he overrides the pin for that session at the moment he creates it.

One agent pinned to `"us"` therefore covers both cases. Model requests under a `"us"` pin cost 1.1x the standard rate on Claude 4.6 and later models. This works on the Claude API and Claude Platform on AWS.